**Code review: a Python pagination loop for the Claude Compliance API**

The function under review collects member preferences from the beta endpoint `GET /v1/compliance/organizations/{org_uuid}/user_preferences` for an Enterprise organization, using the `requests` HTTP library.

```python
def list_preferences(url, headers):
    rows, page = [], 1
    while True:
        body = requests.get(url, headers=headers,
                            params={"limit": 500, "page": page}).json()
        rows += body["data"]
        if len(body["data"]) < 500:
            return rows
        page += 1
```

**Comment 1: `limit` is out of range.** The allowed values run from 1 to 100, and the default is 20.

**Comment 2: `page` is not a counter.** It accepts the token found in the `next_page` field of the previous response. That token is opaque and its format can change without notice, so the code should neither build nor decode it.

**Comment 3: the exit test drops data.** Work per request is bounded on the server, so a short or even empty `data` array may precede further pages. The end is signaled by `next_page` being `null`; the boolean `has_more` likewise reports whether a further page exists.

Revised version:

```python
def list_preferences(url, headers):
    rows, params = [], {"limit": 100}
    while True:
        body = requests.get(url, headers=headers, params=params).json()
        rows += body["data"]
        if body["next_page"] is None:
            return rows
        params["page"] = body["next_page"]
```

Each collected row holds `conversation_preferences`, `cowork_global_instructions` and a `user` object with `id` and the current `email_address`. Rows arrive in the order members joined, oldest first, and appending preserves that order.